**A refused patch in the middle of the loop**

Say the cluster rejects the empty patch for one sandbox claim while the other objects go through. Skipping it is unsafe, since an object that was missed can't be read or deleted once `v1alpha1` is gone. Resolve whatever caused the refusal and rerun the loop, which applies `kubectl patch --type=merge -p '{}'` to each Agent Sandbox object. Step 4 of the self-hosted Claude Managed Agents move to `v1beta1` on GKE is finished when all output lines end in `patched (no change)`.